The tabular-review skill in Anthropic's corporate-legal plugin lists the Google Sheets size cap among its Sheets-specific gotchas: Sheets has a 10 million cell limit. The skill says a legal review won't reach it. It still tells Claude to warn a user who attempts something very large, giving the example of gridding 50,000 documents with 30 columns plus source columns.